**`/contact_center/users/{userId}/skills`**

In the Zoom Contact Center API, `/contact_center/users/{userId}/skills` holds the skills of one user. GET lists them (`ListAUserSkills`) and POST assigns skills to the user (`assignSkills`). Unassigning a single skill takes a longer path that names both the user and the skill, with the operation ID `deleteASkill`. The reverse lookup, which lists the users who have a particular skill, starts from the skill instead and is called `listSkillUsers`.

```
GET    /contact_center/users/{userId}/skills
POST   /contact_center/users/{userId}/skills
DELETE /contact_center/users/{userId}/skills/{skillId}
GET    /contact_center/skills/{skillId}/users
```